Conversational turns and trivial mechanical edits are the only work `claude-opus-5-6` is told to do solo while orchestration mode is on in Anthropic's Python example for the Claude API. Everything substantive should get a parallel-agent workflow by default, without asking first, and findings should preferably be checked adversarially. A system message announcing that the mode is off restores the usual rule, under which the user must explicitly request a workflow. The `Workflow` tool description calls this arrangement standing consent. It relies on mid-conversation system messages, supported on certain models and platforms, and it multiplies token usage.